To follow a month-end close, a finance team needs to see what each task is, who owns it, when it is due, how far along it is and what is stopping it. A table with six columns covers this: Task, Owner, Deadline, Status, Blocker and Notes. Owners are people or roles, deadlines take the form Day T+N (counted in business days after month-end), and the Blocker column is filled in when a task is blocked. This table is the close status dashboard that Claude is told to use by the close-management skill, part of the finance plugin in Anthropic's knowledge-work-plugins repository on GitHub.